Dele runs desktop support for a logistics firm. A dispatcher's Claude pane in Excel lost its chat list after a Microsoft 365 update on Windows, and Dele has found both the earlier storage folder and the one Office uses now. He wants to start renaming folders straight away.

Claude for M365 has a restore procedure for this problem, in which an IT administrator swaps the earlier store of chats and skills into the folder Office currently uses. Two checks come before any change. Dele first closes every Office app. He then opens the in-use `Default\IndexedDB` folder, located inside the `--user-data-dir` folder of Office's WebView2 process, and reads every name there.

If any name ends in `.bak`, folders from an earlier swap are still present. In that case Dele stops, and he doesn't rename or copy anything.